Removing a member from a Claude Team plan does not produce an immediate credit or refund. What the organization gets instead is a free seat: the removed member's seat becomes available to assign to another team member. The rule is the same on monthly plans, when the removal happens in the middle of a billing cycle, and on annual plans, when it happens during the subscription year.